**Checklist: status, source and age before scoring leads**

Skills in Anthropic's Small Business plugin filter and score leads from the business's single CRM of record. This checklist draws on the plugin's shared file crm-of-record.md and covers three lead attributes.

**Status: remove the disqualified leads.**
- HubSpot: read `hs_lead_status` and exclude `Unqualified`.
- Zoho CRM: read `Lead_Status` and exclude `Not Qualified` / `Junk Lead`.
- Salesforce: read `Status` and exclude the org's own unqualified values. Those values come from the field's picklist. Salesforce objects and fields are reachable only through the four Headless 360 tools, `discover`, `describe`, `dispatch_readonly` and `dispatch`. Because `describe` explains operations rather than objects, the skill locates an object-describe operation with `discover`, describes it, and then runs it with `dispatch_readonly`.

**Source: record where the lead came from.**
- The field is `hs_analytics_source` in HubSpot, `LeadSource` in Salesforce and `Lead_Source` in Zoho CRM.

**Age: test the creation date before using it.**
- Creation date is `createdate` in HubSpot, `CreatedDate` in Salesforce and `Created_Time` in Zoho CRM.
- Compare the timestamps across the open leads. In Zoho, all of them can share one `Created_Time` to the second, which marks a bulk import and not a group of leads that arrived together.
- If the timestamps are suspiciously identical, any lead age computed from them is meaningless, because an import date does not show when the relationship started.
- The file names HubSpot's `createdate` and Shopify's `createdAt` as fields that carry the same trap, so this check comes before any scoring on age.